**Where agent-driven code executes when you host Claude Managed Agents**

Code that an agent sets in motion runs in one of two places in self-hosted Claude Managed Agents, the option in which you operate both the Managed Agents service and the sandboxes. The two places have different protections.

*In a worker.* Shell commands and file operations belong to workers. A worker is a program that polls the server for work and carries out the agent's shell and file tools in your sandboxes, and it takes the form of an `ant beta:worker` command or an SDK worker. The server, `cma-server`, never runs these tools.

A worker executes commands without confining them. The agent's `bash` tool is a real shell, and it holds the permissions and the network access of the worker process. Any isolation comes from what surrounds the worker. The Docker Compose stack and the `cma-sandboxes` Helm chart supply that surrounding, because each starts a session's worker in a container or pod of its own. Someone who launches a worker directly has to supply it personally, with a disposable container or VM that holds nothing in need of protection.

*In the server.* Dynamic workflows follow another path. With this feature, agents write scripts, and those scripts run in your server's own process, outside any sandbox. A container around each worker therefore does not enclose them. Workflows are on by default, so a server has this second path without anyone enabling it, and operators should review how workflows run on their server.

| What runs | Where | What isolates it |
| --- | --- | --- |
| Shell and file tools | A worker in your sandbox | The container, pod or VM around the worker |
| Dynamic workflow scripts | The server's process | No sandbox |